An uncached 80,000-token prompt submitted for asynchronous processing costs $0.004 in input at $0.05 per million tokens, and its output is billed at $0.25 per million. An uncached 120,000-token prompt costs $0.03 in input, because prompts over 100,000 tokens pay $0.25 per million input tokens and $1.25 per million output tokens. Both rates are five times higher above the threshold. These are the Batch API prices, in USD, for Claude Haiku 5.5, whose batch pricing depends on prompt length.